Stepping a Claude Opus 5 workload up to effort `xhigh` or `max` requires that thinking stay on, which is the model's default state. An integration that previously switched thinking off has to choose between dropping that setting and holding effort at `high` or lower, the only range in which disabling is allowed. The Claude API answers with a 400 error when either of those two effort levels appears in the same request as `thinking: {"type": "disabled"}`.